**How the Claude API processes stripped thinking blocks**

The Claude API can process a request differently from how it was sent. With Claude Haiku 4.5, which by default keeps only the thinking of the turn in progress, a developer may include every earlier thinking block (Claude's reasoning from previous responses) in the history. When that request adds a user message that isn't a tool result, the API handles it as if those blocks were never there. This also holds for Claude Sonnet 4.5, Claude Opus 4.1, Claude Opus 4 and Claude Sonnet 4 on the platforms that still serve those models.